**Finding a company's peers, customers and partners through Claude**

An analyst who needs to know whom a company competes with, and who its major customers and partners are, can ask Claude in a single prompt:

"Using S&P Global data, identify Microsoft's main competitors from SEC filings and retrieve their revenue growth and operating margins for comparison. Also pull Microsoft's key business relationships including major customers and strategic partners."

The request relies on Claude's S&P Global integration being enabled. Access to that provider's data may call for its own subscription or API key.